**The event stream and the kickoff in Claude Managed Agents**

The event stream is the channel on which a client receives the events of a Claude Managed Agents session, such as `session.status_idle` and `agent.custom_tool_use`. Runtime code opens this stream first and sends the kickoff second. The kickoff is the event that sets the agent working: either `user.define_outcome` with a rubric, or `user.message`, and never both.